`/product-legal:matter-workspace` manages matter workspaces in the Product Counsel Plugin from Anthropic's claude-for-legal repository. A matter workspace isolates one client or matter so that context does not leak across them. The command's options are new, list, switch, close and none. It is meant for multi-client private practice only.

```
/product-legal:matter-workspace
```